**Q: Is there anything in the Claude marketplace for Automation Anywhere? I'd like to describe an automation in ordinary words and have it built for me.**

A: Yes. Automation Anywhere Code is a plugin listed in the Claude marketplace for this purpose. According to its listing, it builds, runs, tests and maintains Automation Anywhere solutions. It accepts two kinds of input: plain-language requests, or a design document, which can be a PDD or an SDD. The plugin works directly in your own Automation Anywhere Control Room, through the Control Room's API. Its scope therefore extends past the first build to running, testing and maintaining the solution.